**Q: I assumed key management had nothing to do with API features. Why did a reviewer flag our customer-managed key when we described our guardrail design?**

Probably because your design leans on structured outputs. On Claude Platform, a customer-managed key turns off or changes some features, and with some models structured outputs are among them.

That matters if you want the offering to count as non-promptable, which requires limits that your product enforces. A common output limit is to have Claude return values through structured outputs, such as product IDs, that your code looks up so customers never see free text. If the key turns off or alters structured outputs for your model, that limit may not behave as planned. Check what the customer-managed key affects for the specific model you use before you rely on this guardrail.